The memo template in the `/oss-review` skill of Anthropic's claude-for-legal ip-legal plugin opens with the work-product header, then the review date, scope and deployment model. A two-sentence bottom line follows, answering whether the code can ship and what has to happen first, with counts by classification and severity and the named approver. After that come top-of-memo flags, per-package blocks grouped by severity, a jurisdiction note, an outbound check if applicable, and approval routing taken from the practice profile.